# Questions and answers: what the browser and computer toolsets leave to you

The browser and computer toolsets are beta classes in the Anthropic Python and TypeScript SDKs, used with the Messages API and not available in Managed Agents. They run the checks you configure, pass approved calls to your driver, and build the `tool_result`. A driver is the code that operates the browser or desktop.

**Does installing the SDK give me a browser or desktop for Claude to use?**
No. Four things are absent from the package: a browser, a desktop, a ready-made driver and a URL policy. The developer brings them. For the driver, you can start from a provider's or write one, for example with Playwright for a browser.

**My `confirm` callable approved a browser call. Is the page still the one it judged?**
Possibly not. `confirm` is the callable that approves or refuses calls, and a browser approval reflects the last state report. Between that report and the action, the page is free to change, and the SDK makes no fresh check of it before execution.

**Can `confirm` recognize a desktop click on a purchase button?**
Not from what it receives. For computer calls it gets the tool and the input, and the screen is not included. A purchase arrives as an ordinary `left_click`, `type` or `key`, so the effect of a click at given coordinates is unknown from those values.

**Will large desktop screenshots be shrunk automatically?**
They will not. The SDK applies no resizing to a computer toolset's images. If one is larger than the requested model's limits allow, the API rejects it, so the driver has to return images that already fit.